**The Plan subagent in Claude Code**

The Plan subagent was introduced for Claude Code's plan mode in version 2.0.28, released on October 27, 2025. Two other subagent changes came with it. Claude became able to choose to resume subagents, and it became able to select dynamically the model used by its subagents. All three changes belong to that single release.